**No stored secret between a hosted agent and its MCP server**

Connecting an agent to an OAuth-protected MCP server raises the question of which credential it presents and who keeps it. For Claude Managed Agents on the Claude API, a beta released on December 8, 2026 let the agent make the call as itself, leaving you without a secret to hold. Access had to be requested first, through the form at https://claude.com/form/workload-authorization-grants. The capability sits within agent identity and goes by the name workload authorization grants.